**200 searches shared with subagents**

Two hundred calls is the web search allowance of an interactive terminal session in Claude Code. Delegating research doesn't add to it: when Claude fans work out to several subagents in parallel, their searches and those of the main conversation are tallied together. This shared count is the session search limit on the WebSearch tool.